**Starting the JSON object for Claude, then restoring the brace**

To have the older claude-2.1 model carry on writing a JSON object, the Claude Cookbook's Python recipe "Retrieval-augmented generation using Pinecone" (February 18, 2024) places the first brace in the prompt itself. Since that character belongs to the prompt, the code joins `"{"` to the front of the returned text to form the complete object:

```python
keyword_json = "{" + get_completion(create_keyword_prompt(USER_QUESTION))
```

Here `get_completion` sends the prompt to claude-2.1 and `create_keyword_prompt` builds it. The f-string inside `create_keyword_prompt` finishes with `\n\nAssistant:{{`, whose doubled brace produces the prompt ending `\n\nAssistant:{`.